Adding an `anthropic-beta` header or altering `output_config` midway through a cached Claude API conversation gets no dedicated `*_changed` label, even with `model`, `system` and `tools` unchanged. The same holds for `output_format`, `context_management`, `thinking` and `tool_choice`, so all of these should be held constant while the conversation lasts. A divergence beyond the comparison horizon of a very long conversation is likewise not located. The request still completes normally, and repeated occurrences call for the manual prompt caching troubleshooting checks. Cache diagnostics reports these cases under the `cache_miss_reason` type `unavailable`.